**Comparing your own logs with a flagged message**

A diff between the request your application logged and the version returned by the beta Safety Cases API can show differences even when both describe the same message. Thinking blocks are gone, any MCP server token is redacted, and a full link may appear as only its host. Where you attached a document or an image, you may find a placeholder or resized images. Anthropic makes these changes to the stored exchange, which a read of a Safety Case's flagged message returns in `details.content`.